**Troubleshooting: `invalid_request_error` from Claude's token counting endpoint**

*Symptom.* A request that the Claude Messages API accepts fails with `invalid_request_error` when the same inputs are sent to the token counting endpoint, `messages/count_tokens`, which reports input tokens before a message is sent.

*Why it happens.* The endpoint accepts nearly the same inputs as message creation, but it refuses three kinds. Check the request for each.

1. **A server tool is listed.** Web search, web fetch, code execution and tool search all trigger the error. Every server tool does, with one exception, the advisor tool. Client tools, such as a `get_weather` tool defined with a `name`, `description` and `input_schema`, are supported and are not the cause.
2. **The request uses the MCP connector.** The Messages API accepts the connector, and the token counting endpoint does not.
3. **An `image` or `document` block has a `url` or `file` source.** These source types are rejected for images and for PDFs.

*Fixes.* The third cause has a direct remedy: encode the image or PDF as base64 and send it that way, and the endpoint will count it. The first two causes are handled differently. For a request that relies on the rejected server tools or on MCP servers, send it to the Messages API and read the `usage` object of the response, which reports the tokens used.

*A related rejection.* An embedded image block with `"oversized_image": "error"` is refused at count time exactly as the Messages API would refuse it. Unlike the three causes above, this behavior is shared by both endpoints, so a rejection on that ground predicts the same result when the message is created.